TLS encryption from Anthropic to your proxy, called the TLS session in a Claude Enterprise MCP tunnel, stops networks and systems on that hop from changing Model Context Protocol (MCP) payloads. A system that does no more than forward or log the hop, Anthropic's content delivery network (CDN) for example, can't read the requests or the credentials in them there. The first hop is different: between the member's app and Anthropic, the CDN can read tool arguments and results.